The AWS Data Analytics plugin is described in its Claude marketplace listing as covering managed Iceberg tables on S3 Tables. That listing also credits the plugin with two tasks involving the AWS Glue Data Catalog: inventory and asset discovery. S3 Tables and AWS Glue are both among the services that the plugin's short summary names for its data lake, analytics, and ETL (extract, transform, load) workflows.